**Q: How does the MCP Enterprise IG sign off on a recommendation? Majority vote?**

It uses lazy consensus, which means approval by absence of objection. When the Model Context Protocol (MCP) Enterprise Interest Group (IG) finalizes a recommendation to a Working Group, the recommendation is posted on GitHub for a 7-day review period among participants. If nobody raises an objection, it is considered approved. From there the facilitators take over: they package approved recommendations and deliver them to the relevant Working Group or Interest Group. A participant who disagrees needs to say so within those 7 days, since silence lets the recommendation pass.